Giving an AI tool access to a Mac's clipboard history and pinboards calls for a link between that tool and Paste. One such link is a local MCP server that serves as a bridge, usable by Claude Desktop, Claude Code, Cursor, Codex and other AI tools. In the Claude marketplace, the plugin that supplies this bridge is called Pasteapp.